A grant-finding assistant for small nonprofits downloads funders' guideline documents. To make the deadlines stick, the developer considers pasting each document into an operator-level note mid-chat.

That is the wrong container. A mid-conversation system message in the Claude Messages API (`role: "system"` inside `messages`) is treated as coming from the application operator and takes precedence over user turns in a conflict. A funder's text is third-party content. Retrieved documents, tool output and anything similar belong in `tool_result` blocks, and the only input to relay through the system role is what the conversation's own end user typed. For an agent on `claude-opus-5-6`, the document returns as the answer to the tool call that fetched it:

```json
{
  "role": "user",
  "content": [
    { "type": "tool_result", "tool_use_id": "toolu_01", "content": "Guidelines: applications close on May 1." }
  ]
}
```

Facts the app itself observes, such as a changed setting, remain suitable for a system message.